Claude Models on Google Cloud comes in a Google managed form and an Anthropic managed form, and the Anthropic Python SDK has a separate class for each. For the Anthropic managed form, run `pip install "anthropic[google_cloud]"` and use the beta client `AnthropicGoogleCloud`. For the Google managed form, run `pip install "anthropic[vertex]"` and use `AnthropicVertex`.

```python
from anthropic import AnthropicGoogleCloud  # Anthropic managed
from anthropic import AnthropicVertex       # Google managed
```